**Claude Code 2.1.327: workflows paused at a usage limit**

Claude Code 2.1.327 changed what happens to a workflow in the terminal that is paused at a usage limit. After a login, the workflow stays paused. The pause lasts until one of two things happens: the earlier login returns, or the user types a prompt.